**The estate-and-tax-brief skill: checking a plan against its accounts**

Claude for Financial Advisors is a plugin from Anthropic, published in the GitHub repository anthropics/claude-for-financial-advisors, that gives advisors ready-to-run workflows for Claude Cowork. Its skills are plain written instructions, and one of them, estate-and-tax-brief, prepares a meeting-ready estate and tax brief for a single household. The question it answers for the advisor is whether the household's accounts are actually set up the way its estate plan intends.

The skill states its reasoning directly. In its words, the mismatch between "what the documents say" and "what the accounts show" is where estate plans quietly fail, and the failure often goes unnoticed until it is too late to fix. The brief is therefore built from two bodies of data set against each other.

The first body comes from the estate platform, Wealth.com. From it the skill pulls the estate plan, meaning the plan's structure, the signed status of each document and the balance sheet. Wealth.com also supplies the prior-year tax look-back and that year's tax constants.

The second body comes from the systems that hold or report on the accounts. The skill cross-checks the plan against account titling and beneficiaries at the custodian, Schwab, and at the portfolio and alternatives platforms Orion Connect, Addepar, CAIS and iCapital.

Where the two sides disagree, the brief surfaces the problem as a prioritized flag. Three kinds are named: unfunded trusts, titling mismatches and beneficiary gaps. The plugin's README describes the whole plugin as educational and operational support for advisors and states that it is not investment, legal or tax advice.